Tomás, a grant writer at a nonprofit, pays for his own Claude Pro plan. He wants Claude to find past proposals in his work OneDrive, and he has spent a while looking for an organization settings page where something must be switched on first.

No such step applies to him. On Free, Pro, Max, and Ultra plans, the Microsoft 365 connector needs no setup in Claude. Two requirements on the Microsoft side remain for connecting a work account:

1. A Microsoft Entra Global Administrator must approve the connector for the nonprofit's tenant, its organization in Microsoft Entra. This holds on every Claude plan.
2. Tomás needs an active Microsoft 365 account in that tenant, as does each person who connects.

His next move is to ask the nonprofit's Global Administrator whether the connector has been approved.